Grouping Claude Compliance API Activity Feed records by organization needs a bucket for empty values. Events with no tie to an organization, including those that belong to an account, report `null`. Copied activities need care as well: the value names the destination of the copy. All other records name the organization in which the activity happened. The field holding this value is `organization_id`, for example `org_01Wv6QeBcDfGhJkLmNpQrSt8`, and `organization_uuid` follows identical rules in UUID form, for example `abcdef01-2345-6789-abcd-ef0123456789`.